**Every tool call needs a result, as far as I know. So for a Managed Agents custom tool call marked `deny`, I reply with something like "permission denied"?**

Send nothing. In Claude Managed Agents, a custom tool is one that your application executes, and each call arrives as an `agent.custom_tool_use` event with an `evaluated_permission`. When that value is `deny`, two things are off limits: executing the tool, and sending a custom tool result for that call. A "permission denied" text is still a result, so it falls under the rule too.

In Go, that means no `OfUserCustomToolResult` event through `client.Beta.Sessions.Events.Send` for the denied call's ID. If you let the SDK's session tool runner (`client.Beta.Sessions.Events.NewToolRunner`) execute tools, use the latest SDK, because an older runner can run a denied call.